Drawing a sequence diagram for a tide-forecast app's maintenance agent, a developer labels both the push arrow and the review-request arrow "GitHub token". The diagram is wrong, because Claude Managed Agents authenticates those two steps separately.

The pull request flow has three steps:

1. The agent edits files in the repository mounted as a `github_repository` session resource.
2. It pushes the branch by running `git` through `bash`. An Anthropic-side git proxy authenticates the push using the resource's `authorization_token`, a GitHub Personal Access Token.
3. It creates the PR with the GitHub MCP server's `create_pull_request` tool. That call is authenticated by the GitHub MCP OAuth credential held in a vault, which the session attaches through `vault_ids`.

The corrected diagram labels the push with `authorization_token` and the PR creation with the vault credential. A successful push therefore shows only that the first of the two credentials works.